Creation is the only moment at which a Claude Managed Agents (beta) session can be given a budget, so the spending cap must be decided before the create call is made. A Rust program expresses the cap in cents as a `BetaMonetaryAmount`, wraps it with `BetaManagedAgentsBudget::limit`, and hands the result to `.budget(...)` on `SessionCreateParams`. This Anthropic Rust SDK example caps a session at $5:

```rust
let cap = BetaMonetaryAmount::builder().amount("500").currency(BetaCurrency::Usd).build(); // 500 cents
let params = SessionCreateParams::builder()
    .agent(&agent_id)
    .environment_id(&environment_id)
    .build()
    .budget(BetaManagedAgentsBudget::limit(cap));
let session = client.beta().sessions().create(params).await?;
```